`vault_ids=[vault.id]` is the Python SDK argument that connects a new Claude Managed Agents (beta) session to a vault of stored OAuth credentials. It takes a list, even for a single vault, and serves agents whose MCP tools require authentication. In this example `agent`, `environment` and `vault` were all created earlier:

```python
vault_session = client.beta.sessions.create(
    agent=agent.id,
    environment_id=environment.id,
    vault_ids=[vault.id],
)
```

Anthropic manages token refresh. Most Managed Agents session samples need changes on Amazon Bedrock.